Linked billing moves the cost of the Claude usage in a product to the product's customers. Each customer pays for that usage through their own Claude organization. It is one of the features powered by Claude Platform OAuth, where people use their Claude account to approve what a product asks for. Because Claude Platform OAuth is in beta, endpoints, parameters, and behavior can change, and it might not be suitable for production use.